**Our script marks the Cowork OpenTelemetry protocol as "not configured" whenever `new_otlp_protocol` comes back null. That's the right reading, isn't it?**

It isn't, because null has two meanings there. In the `org_cowork_otlp_settings_updated` activity of the Claude Compliance API feed (`GET /v1/compliance/activities`), which logs changes to an organization's Cowork OpenTelemetry export settings, `new_otlp_protocol` is null when the protocol is unset and also when this particular update did not modify it. An update that changed only the endpoint would show a null protocol even with a protocol configured.

The same ambiguity applies to every `previous_otlp_*` and `new_otlp_*` field: endpoint, protocol, resource attributes and content capture. Your script should label null as "unset or not modified by this update".